Planning a migration for a furniture-assembly helper on Claude, a developer cites an encouraging result to her team: a cheap setting once jumped from failing to nearly perfect after a prompt fix. She hopes her quick checklist pass over the old prompt will do the same.

The result is real, but it came from different work. In one measured migration, the mid-tier model's low-effort cell (that model-and-effort pair) went from 0.64 under the dated prompt to 0.98. The rescue came from round 3 of a transcript-driven cleanup on the frozen model. Whether the lighter mechanical audit, done before the model × effort grid is explored, recovers such cells alone is untested.

She should freeze the model, tune the prompt on it, and then re-test one cheaper cell on her own eval: one effort notch lower, or one tier lower at the effort that just passed.